A coding-assistant team wants its build pipeline to fail whenever a change starts rewriting earlier turns. Their agent runs on Claude Fable 5.2, where preserved thinking binds each `thinking` block to the conversation before it, so such rewrites lose reasoning or fail the request. Their first attempt parsed printed output with text matching.

Exit codes make that unnecessary, because a non-zero exit is the CI signal. The replay script `drop_block_probe.py`, which resends captured Claude API requests, exits 0 with no break, 1 when a conversation was inconclusive, and 2 when at least one conversation broke. These codes are not ordered by severity, so the pipeline should match specific values when it needs to tell the outcomes apart.

The diff script `prefix_diff.py`, which compares consecutive requests, exits 1 on any mismatch or chain break. A 1 therefore means something different from each script.